**Q: A user asks for a README summary, adds a second file a moment later, then wants a comparison. Will Claude Managed Agents (beta) give my bridge three disjointed replies?**

The agent processes the messages in order and responds to all three as a coherent turn. Open the stream first, then send them into the same session. In this TypeScript sketch, `openStream` and `sendMessage` stand for your own helpers:

```ts
const stream = await openStream(sessionId);
await sendMessage(sessionId, "Summarize the README");
await sendMessage(sessionId, "Actually also check the CONTRIBUTING guide");
await sendMessage(sessionId, "And compare the two");
```

Read the response from `stream`. A session at `requires_action` or `budget_reached` rejects a `user.message` with a 400, though with async tools a session waiting on you usually accepts it.